Limiting the billing damage that partly trusted code can do is a design question for any app that charges Claude usage to customers. If all such requests originate in your own back end, the operator service account can bill customers and nothing more is needed. The situation differs when an agent's sandbox or a single-tenant deployment makes the calls for one customer. There, Claude Platform Linked billing (beta) offers that customer's own OAuth access token, which confines charges from a bug or leak to that one customer.